A procurement team wants an agent that looks up suppliers' current catalogs online before recommending vendors. The developer building it on Claude Managed Agents (beta) needs the agent to search for pages and read them. The agent toolset, type `agent_toolset_20260401`, takes a `configs` list where individual tools are enabled by name, and research on the web calls for `web_fetch` and `web_search`. With the Python SDK, she passes this to `client.beta.agents.create(...)`:

```python
tools=[{"type": "agent_toolset_20260401",
        "default_config": {"permission_policy": {"type": "auto"}},
        "configs": [{"name": "web_fetch", "enabled": True},
                    {"name": "web_search", "enabled": True}]}]
```

Both web tools are switched on explicitly, and `default_config` sets the permission policy to `auto`. If the agent also has a `{"type": "self"}` roster entry, the copies it delegates supplier lookups to have the same tools as the original, web access included.